How does a service on a bare-metal host obtain an Anthropic access token when its identity comes from Idira Secure Workload Access (SWA)? Provided the SWA Agent runs there, the service swaps its JWT-SVID (a short-lived token holding its SPIFFE ID) for the access token and then calls the Claude API. A service in a Kubernetes pod or on a virtual machine with the agent can do the same. The mechanism behind the swap is Workload Identity Federation, abbreviated WIF.